**Would `2001:db8::/16` work as an entry in the Claude IP allowlist? And is there a cap on entries?**

No, a `/16` is too broad for IPv6. In the IP allowlist (beta), which restricts your Claude organization's covered requests to listed addresses, a CIDR range can be no wider than `/32` for IPv6 or `/8` for IPv4. So `2001:db8::/32` is as wide as an IPv6 entry gets.

Both address families are supported, and every entry is either one address or one CIDR range:

```
203.0.113.5
203.0.113.0/24
2001:db8::/32
```

The first is a single IPv4 address, and the other two are ranges. As for the cap, the list holds a maximum of 1,000 entries.